Knowing that a HubSpot lead has notes reveals nothing about what those notes say, which is why the count in `num_notes` can never earn the keyword bonus by itself. The text of the notes has to be retrieved first. If a note body holds "urgent," "ASAP," "deadline," or "budget approved", the lead gains 15 points. That bonus is one signal in the 0–25 urgency dimension defined by lead-triage, a skill in Anthropic's Small Business plugin.